Searching for the substring "review" seemed a quick way to fill the "needs re-signing" tab in a fitness-studio franchise's admin app. The tab now mixes in settings that nobody ever signed. Its data is the Security posture response from Claude Platform's Compliance API, which has two similar-looking values that are not related. The control status `review` applies to an automatic control whose current value is looser than the recommended value; it is rated `failed`. The attestation state `review_due` sits inside the `attestation` object, a person's sign-off, and means that the sign-off's end date has come. The two live in different fields and call for separate tests in Python:

```python
too_loose = control["status"] == "review"
att = control["attestation"]
end_date_reached = att is not None and att["state"] == "review_due"
```

The re-signing tab uses `end_date_reached`, and `too_loose` belongs in a list of settings to tighten.